# How a self-hosted Claude Managed Agents sandbox gets its work

Claude Managed Agents (CMA) sessions can run in sandboxes that you host yourself. The `sandboxes/` directory of the anthropics/anthropic-cli repository supplies what is needed to do this for many sessions at once, with one isolated sandbox per session: a dispatcher, the image that a sandbox runs, and a Helm chart that deploys both on a Kubernetes cluster. Each session becomes one gVisor pod, managed by the kubernetes-sigs Agent Sandbox controller.

**The dispatcher.** One pod, `cma-dispatcher`, holds the environment key. It polls the environment's work queue, assigns every session a sandbox pod of its own, and passes that pod a work secret over TLS. The work secret embeds a short-lived session token. The environment key itself never reaches a sandbox pod.

**The `fetch` container.** Inside the sandbox pod, `fetch` proves who the pod is and receives the work secret. On the upstream Agent Sandbox controller the sandbox comes from a warm pool, and `fetch` presents a Kubernetes service-account token scoped to the dispatcher. The GKE add-on works differently: there the proof is a nonce, a random value made for that sandbox alone.

**The `worker` container.** The second container runs this command for that one session:

```sh
ant beta:worker run
```

It works on a `/workspace` volume, runs as another user, and holds neither the service-account token nor the nonce.

**The end of a run.** After the worker exits, the dispatcher chooses between two outcomes. A sandbox whose session is over is deleted, and any other sandbox is suspended.